**How betas get switched on in Anthropic's Python SDK**

Enabling a beta alters the behaviour of the Claude API, so the CLAUDE.md guide in `anthropics/anthropic-sdk-python` tells contributors not to enrol a caller in one that the call has no need for. Where a beta is needed, the individual method supplies it by default, and a helper relying on a beta-gated feature does likewise. Callers keep control in two ways: whatever they list in `betas` is joined with the default, and whatever they set in `extra_headers` overrides it. The header involved is `anthropic-beta`.